Getting past the proof-of-concept (PoC) stage with Claude Code, Skills, MCP and a custom harness is a subject treated through real examples in one Code with Claude session. Both management and development-floor viewpoints are represented, according to the session description. The session is the one from Mizuho Financial Group, given by Tatsuto Fujii and Kentaro Someya.